**Where do artifacts from Claude Code end up?**

*I figured terminal-made artifacts live somewhere separate from the ones I make while chatting on claude.ai. Which place do I check?*

There is only one place to check. Artifacts that you create from Claude Code appear in the same gallery as the artifacts created in your claude.ai conversations.

An artifact from Claude Code is a live, interactive web page that the session publishes to a private URL on claude.ai. If you publish a page from a coding session today and made another artifact in a claude.ai conversation last week, both show up together in that gallery, with no separate Claude Code collection to hunt for.